**Choosing names that show a component's purpose**

Names like `misc.md`, `temp.sh` and `utils/` are ones to avoid in a Claude Code plugin, while `code-quality-checker.md` and `api-integration-testing/` indicate purpose. A command name of 2-3 words, such as `run-ci` or `review-pr`, balances brevity with clarity. Agents are named by role (`test-generator`) and skills by topic (`api-design`). Related components should match, so the agent related to a `test-runner` command is `test-runner-agent`. All of this comes from the naming best practices in the plugin-structure skill of Anthropic's plugin-dev plugin.